A freelance web designer named Hana has heard that Claude can be given reusable task packages, but she cannot picture what a real one looks like or whether any touch her mix of visual and technical work. She wants finished examples to read.

The anthropics/skills repository on GitHub holds skills that demonstrate what is possible with Claude's skills system. A skill is a folder of instructions, scripts and resources that Claude loads dynamically. The examples range from creative applications (art, music, design) to technical tasks (testing web apps, MCP server generation) to enterprise workflows (communications, branding and similar).

Each skill is self-contained in its own folder, with a `SKILL.md` file containing the instructions and metadata that Claude uses. Hana can open one folder at a time and start with that file. The README suggests browsing the skills for inspiration or to understand different patterns and approaches.